The Message Batches API offers what Anthropic calls enhanced throughput. Developers who submit queries to Claude in asynchronous batches get higher rate limits, which lets them process much larger request volumes. According to Anthropic's October 8, 2024 announcement, this batch traffic does not impact the developer's standard API rate limits.